**How to Run a Marketing Test the Way the performance-report Skill Recommends**

The performance-report skill in Anthropic's Marketing plugin treats testing as the fifth of seven steps: Identify, Diagnose, Hypothesize, Prioritize, Test, Measure, and Scale or iterate.

**Before designing anything**

1. Find the metrics that fall short of their target or benchmark (Identify).
2. Work out whether the trouble lies in impressions, clicks, conversions or retention (Diagnose).
3. Name a likely cause, which may be audience, message, creative, offer, timing or technical (Hypothesize).
4. Rank the possible fixes by biggest impact for least effort (Prioritize).

**Setting up the experiment (Test)**

5. Design the experiment so that it validates the hypothesis, and change one variable at a time to keep the results clean.
6. Define the success metric before the test launches.
7. Calculate the required sample size before starting, and do not end the test early.
8. Let the test run for at least one full business cycle. The skill says this is typically one week for B2B (business-to-business) marketing.

**After the results arrive**

9. Check whether the change improved the metric (Measure).
10. Roll out a win broadly, or iterate if the test was inconclusive or failed (Scale or iterate).
11. Document the test and its result, whatever the outcome was.
12. Share the learnings across the team.

The skill gives reasons for the last two items. It describes failed tests as valuable information. It also says that a test confirming the status quo is not a failure, because such a result builds confidence in the current approach.